**Code review: an MCP SDK change that only partly implements SEP-2106**

*Change under review:* a TypeScript SDK for the Model Context Protocol (MCP) adopts SEP-2106 (created 2026-01-06, status Final). The patch edits one thing, the type of `structuredContent`, the field that carries a tool's structured result. It goes from `{ [key: string]: unknown }` to `unknown`.

**Approved part.** The proposal's implementation guidance asks SDKs to make `structuredContent` types accept any valid JSON value, and this edit does so. It is source-breaking for typed consumers, because TypeScript forbids property access on `unknown` without a narrowing guard:

```typescript
const sc = result.structuredContent;
if (sc && typeof sc === "object" && !Array.isArray(sc)) {
  const temp = (sc as Record<string, unknown>).temperature;
}
```

The release notes should describe this migration.

**Missing: `outputSchema`.** The type for a tool's result schema still demands `type: "object"`. The guidance says to remove that constraint so any valid JSON Schema is allowed.

**Missing: `inputSchema`.** The type for a tool's argument schema still lists only `type`, `properties` and `required`. It needs to allow any additional JSON Schema properties. Keep `type: "object"` in this one, since the constraint is dropped only for output.

**Missing: JSON Schema definitions.** The last item in the guidance is to update these so they match the loosened `inputSchema`, `outputSchema` and `structuredContent` types. The patch leaves them untouched.

**For comparison.** The reference implementation that demonstrates the loosened types is the branch `olaservo/typescript-sdk@sep-834-v1x`, available from npm as `@olaservo/mcp-sdk@1.25.2-sep834.4`. SEP-2106 does not reflect protocol changes made after it was finalized, so check the current MCP specification before merging.